An engineer working on a video-game quest generator uses Claude Managed Agents with multiagent orchestration on, so a session can have several threads. He wants to follow just one of them from beginning to end, and his current method is picking entries out of a mixed list by eye.

OpenTelemetry spans, the individual steps recorded in a trace, carry an ID for this. The attribute `gen_ai.conversation.id` holds the session thread ID. Despite its name, it identifies a single thread; the ID for a whole session with all its threads is `anthropic.session.id`.

To read one thread as a transcript, he groups spans by `gen_ai.conversation.id` in his observability platform and sorts them by start time. The messages themselves are on the spans when the content mode is Full content, since the default Metadata only mode leaves out prompts and responses.